An MCP App that picks its layout from the display mode alone can't tell a panel about half the chat area's width from a full screen view in Claude. The reason is that an app in the side panel, which sits beside the conversation on web and desktop where it's offered, reads `fullscreen` as its mode exactly as it would in full screen. Developers of these in-conversation interfaces should let the container's dimensions drive the layout instead.